The context-aware example command in the interactive-commands reference of the plugin-dev plugin's command-development skill (anthropics/claude-plugins-official) is a Claude Code slash command that detects the project's language and varies what it asks through AskUserQuestion, the tool that presents questions with options. A TypeScript project gets the first question below, and a Python project gets the second.

```markdown
Question: "Which TypeScript features should we enable?"
Options:
  - Strict Mode (Maximum type safety)
  - Decorators (Experimental decorator support)
  - Path Mapping (Module path aliases)

Question: "Which Python tools should we configure?"
Options:
  - Type Hints (mypy for type checking)
  - Black (Code formatting)
  - Pylint (Linting and style)
```